**Why an expired token still worked**

During testing, QA engineer Hana let an access token run out, waited two minutes, and called the team's C# tool server again. The call succeeded, and she filed a bug.

What she saw is a default of ASP.NET Core's JWT bearer authentication. In a Model Context Protocol (MCP) server built with the C# SDK, `AddJwtBearer` fetches the signing keys from the authorization server, the service that issues tokens, and checks four things on every token: signature, issuer, audience, and lifetime. Unless told otherwise, it keeps accepting a token for five minutes past its expiry.

The `ClockSkew` setting narrows that window:

```csharp
.AddJwtBearer(options =>
{
    options.TokenValidationParameters = new TokenValidationParameters
    {
        // issuer, audience and algorithm settings also go here
        ClockSkew = TimeSpan.FromSeconds(30),
    };
})
```

After the change to 30 seconds, Hana's two-minute-old expired token is refused.